Sometimes the messages in a Claude Code conversation are over 32MB on their own, so compacting cannot help and no retry happens. Your options are to double-press Esc and go back to before the turn that brought in the large content, or to run `/clear`. Non-interactive mode words the advice as reducing the input or beginning a new session. On a direct Claude API connection, you recognize this case by `Request too large for the API's 32MB request limit` together with `compacting cannot make it fit`.